**If I give someone one of my extra Claude holiday guest passes, what do they actually get? Will they be charged, and is there anything in it for me?**

Each extra guest pass from the Holiday 2026 promotion gives your friend 7 days of Claude Pro, provided they're new to paid Claude. Warn them about renewal: after the 7 days, it renews at Pro's regular price where they live, unless they cancel. You do get something if your friend goes on to pay for a plan, namely $10 in usage credits, which expire one year after you receive them. The Guest Pass Terms apply: https://www.anthropic.com/legal/guest-pass-terms